**Comparison: the French and English descriptions of Contract-Factory — Sociétés & SIREN**

The Claude marketplace entry for the Contract-Factory — Sociétés & SIREN plugin describes it twice, first in French and then in English. Setting the two texts side by side explains the French terms in the plugin's tool names.

*Origin of the data.* The French text says the official data on French companies is drawn from the "Registre National des Entreprises (RNE)". The English text calls the same register the "National Business Register (RNE)".

*Establishments.* "Listez ses établissements et leurs SIRET" corresponds to "list its establishments and SIRET numbers". Both say that the plugin can show a company's establishments together with their SIRET numbers. SIRET goes with establishments, whereas SIREN, the term in the plugin's title, is the number used to search for the company itself.

*People.* "Retrouvez toutes les sociétés dirigées par une personne" is given in English as "find every company a person manages". In the description of a company's profile, "dirigeants" corresponds to "directors".

*The provider.* Here the two texts differ slightly. The French describes Contract-Factory as a platform for both the creation and the management of companies, while the English mentions only company formation.

*The tools.* A single list of five tools follows both descriptions:

- `check_name_availability`
- `get_company`
- `get_dirigeant_companies`
- `get_etablissements`
- `search_company`

Three of these names are entirely English. The other two keep a French word: `get_dirigeant_companies` contains "dirigeant", and `get_etablissements` contains "établissements" written without its accent.